**`skipWebFetchPreflight` in Code sessions**

`skipWebFetchPreflight` is a Claude Desktop on 3P (third-party) configuration key that turns off the domain check Claude Code's Web Fetch tool makes against `api.anthropic.com`. The app passes it directly to the Claude Code process for each Code session. Most keys passed this way cannot be overridden, but this one can: a separately deployed Claude Code managed-settings file that sets `skipWebFetchPreflight` takes precedence over the Desktop value.